Three parts of an acquisition profile stay in place no matter how tight the 2-page budget gets. One is Integration Considerations, numbered section 8. Another is the core table of the Financial Summary, section 5. The third is Business & Product Overview, section 2. The S&P Global tear-sheet skill protects these three from space cuts in its Corporate Development (Corp Dev) tear sheet template, which is written for an internal team assessing a potential acquisition.